A legal engineer who tries out many community skills finds the pre-install review too fussy and wants it gone. He works with the Legal Builder Hub plugin from Anthropic's claude-for-legal repository, where that review is `/skills-qa`.

`/skills-qa` exists to run the Legal Skill Design Framework checks: nine design parameters, three legal failure modes and a trust-surface check. The plugin's `customize` skill states that turning them off defeats the point. It therefore tells Claude to flag guardrail degradation, and, when a user wants lower strictness, to recommend the middle band rather than disabling the check.

Through `/legal-builder-hub:customize` he can move QA strictness from strict to middle. In the skill's example wording, `/skills-qa` then reports the same findings but does not block install on the medium band unless he confirms.